A developer advocate at Anthropic has finished a demo and wants it to appear in anthropics/claude-code-playground. His first instinct is to clone the public GitHub repository and add a folder there.

That is the wrong place to start. CONTRIBUTING.md says that new entries are added by Anthropic staff only, and that this happens in the private source repository. As a staff member he is allowed to add an entry, but the work belongs in the private repository, not the public one. Content reaches the public repository later through a manual step, when a maintainer exports from a clean checkout of the private `main`. A friend of his outside Anthropic could not add an entry at all, since the task is limited to staff.